# Two Threats, Two Defenses: `state` and PKCE in Zoom OAuth

A Zoom OAuth flow sends the user to Zoom to authorize an app and returns an authorization code that the app exchanges for tokens. The OAuth guide in the Zoom plugin, a partner-built Claude plugin kept in Anthropic's knowledge-work-plugins GitHub repository, pairs two defenses for this flow.

The first is the `state` parameter, which provides protection against Cross-Site Request Forgery (CSRF). The app generates a random value, Zoom includes it in the callback, and the app rejects the request if it does not match. The second is PKCE, which protects against interception of the authorization code by means of a `code_challenge` sent at the start and a `code_verifier` supplied at the token exchange. Since each addresses a separate threat, the guide advises using both for maximum security. Its best practices single out mobile apps and single-page apps (SPAs) as the ones that should combine `state` with PKCE.

Both defenses are visible in the authorization request. In the plugin's combined example, the app redirects to `https://zoom.us/oauth/authorize` with these query parameters:

- `response_type`, set to `code`
- `client_id`
- `redirect_uri`
- `state`, for CSRF protection
- `code_challenge`, for PKCE
- `code_challenge_method`, set to `S256`

The last three are set like this:

```javascript
authURL.searchParams.set('state', state); // CSRF protection
authURL.searchParams.set('code_challenge', code_challenge); // PKCE
authURL.searchParams.set('code_challenge_method', 'S256');
```

One parameter carries the CSRF defense, and two carry the PKCE defense.